"Learn to work agentically" is one of the six sections of AI Fluency for Scientists (beta), a Claude Academy course. It starts from a limit of chat: the user directs every step, so the AI saves time only while the user is there. Learners see how to hand over a whole workflow and judge whether to trust the result. They finish with a tested skill that does part of their work the way they would, plus an agent that reports on their field every week.